A field name alone may not say what value belongs in it, so a structured outputs schema can carry explanatory text. With the Claude Java SDK, where the JSON schema comes from your Java classes, that text is written in Jackson annotations found in `com.fasterxml.jackson.annotation`. To explain one field or getter method, use `@JsonPropertyDescription`; to explain a whole class, use `@JsonClassDescription`.

```java
import com.fasterxml.jackson.annotation.JsonPropertyDescription;

static class Person {

    @JsonPropertyDescription("The first name and surname of the person")
    public String name;
}
```